The first new Code session after a fix can still report that a plugin's path is outside the allowed workspace folders, and in that case the user opens a second one. Before either session, the updated Claude Code managed settings must arrive on the device and Claude Desktop must be restarted. Those settings list the plugin under `enabledPlugins` and can leave out `allowManagedHooksOnly`, a key that blocks users' own hooks. They also have to know the plugin's marketplace, so an unregistered marketplace is added under `extraKnownMarketplaces`.